Tomasz wrote two custom tools for a warehouse agent in the Python Claude Agent SDK: one looks up stock levels and the other deletes expired listings. So far, the only sign of which one changes data is a sentence he typed into each description. He wants that information as structured metadata.

MCP (Model Context Protocol) tool annotations serve this purpose. They are metadata hints attached to a tool. Version 0.1.31 of the Python SDK added an `annotations` parameter to the `@tool` decorator, with hints like `readOnlyHint`, `destructiveHint`, `idempotentHint` and `openWorldHint`. That release also re-exported `ToolAnnotations` from the SDK package for convenience:

```python
from claude_agent_sdk import ToolAnnotations
```

Through the decorator's `annotations` parameter, Tomasz marks the stock lookup with `readOnlyHint` and the deletion tool with `destructiveHint`.